Two services behind a concert-ticketing site call Claude. An older one builds its HTTP requests by hand, and a newer one uses the `anthropic` crate in Rust. An engineer comparing them notices that the Rust code never says which revision of the interface it speaks, and wants to know what it is using.

Every request to the Claude API uses an API version. The Anthropic Rust SDK (in beta) sends one itself, and the documented version of the SDK sends `2026-10-21`. That explains why a call such as this one names no version:

```rust
let message = client.messages().create(params).await?;
```

The value `2026-10-21` is tied to that version of the SDK, so the engineer records the two together. The API version is also distinct from the crate's own version number, which follows SemVer as Cargo defines it.